An engineering director preparing a proposal for his leadership wants a concrete figure: how much of a real company's code work starts with an AI agent in chat, rather than with a developer.

One data point comes from Anthropic's own webinar page, "How Anthropic works with Claude Tag in Slack". There, Anthropic stated that it had run on @Claude in Slack for the past year, and that @Claude was opening roughly 65% of Anthropic's pull requests. @Claude is how people address Claude Tag, the Claude presence in Slack. A pull request is a proposed code change submitted for review.

If the director cites the number, he should attribute it to Anthropic, describe it as approximate ("roughly 65%"), and note that it concerns pull requests opened at Anthropic specifically.